**Resuming a disabled organization webhook endpoint**

A disabled organization webhook endpoint in the Claude API can start receiving deliveries again after one update request. That same request clears the endpoint's `disabled_reason` field. It does not bring back missed events, since anything that happened while the endpoint was disabled is never sent. The change is made by passing `state` with the value `"enabled"` to Update Organization Webhook Endpoint. This beta operation needs the `anthropic-beta: webhooks-2026-10-07` header and per-organization activation by Anthropic, and it is closed to organizations with HIPAA readiness enabled.